A museum's communications officer wants to package the house style for an agent and asks what the smallest possible starting point is. For Agent Skills, the folders that give agents domain expertise, the answer is a single file. SKILL.md is the one required file in every skill.

The file has two parts. At the top is YAML frontmatter with two required fields, `name` and `description`. After it come Markdown instructions that the agent follows. Anthropic's January 22, 2026 article on Agent Skills shows this minimal frontmatter:

```
---
name: brand-style-guidelines
description: Anthropic's official brand colors and typography…
---
```

The officer would fill in those two fields for the museum and write the style rules below them in Markdown.